**One hour versus ten minutes in a Claude sign-in**

Two lifetimes appear after a person signs in to an app with Claude, a beta feature. The 1-hour lifetime belongs to the access token, returned with `token_type` `Bearer` and `expires_in` `3600`, which sign-in has no use for. The response also names the granted scopes under `scope`. The 10-minute lifetime, counted from issue, belongs to the one field that says who the person is: `id_token`.